Staff at an architecture practice use Claude Enterprise to draft project proposals. The firm's lone developer has already created a key in Azure Key Vault and wants Anthropic to encrypt stored data with it, but he isn't sure his own account can finish the job.

What he is preparing is customer-managed encryption keys (CMEK), an optional feature in which Anthropic encrypts certain data at rest with a key the customer controls. On Claude Enterprise, setting it up requires one of two roles: Owner or Primary Owner. If he holds neither, a colleague who does has to carry out the setup. The role names differ on other products, so the Organization Admin requirement he may have seen belongs to Claude Platform.

The practice must also be eligible, and it turns CMEK on by contacting its Anthropic account team.